A marina-management chatbot has never removed a customer entirely, and now a yacht club with a dedicated workspace and its own storage is gone for good. The developer asks for the full sequence.

Deleting the user profile of an Enterprise Frontier Safeguards (EFS) customer with a linked workspace takes five steps on Claude Platform:

1. Stop all requests carrying the user profile ID, have the club respond to open Safety Cases, and wait until they close.
2. Download needed files and results, and delete those that must be erased.
3. Archive each linked workspace, following the steps for an attached user profile. This is irreversible and detaches the bucket.
4. Wait 3 hours if a bucket was attached; the API refuses the delete until then.
5. Send the delete request.

The club keeps its bucket, any key, and Anthropic's access to both.